**Some of the projects we need to charge back are private to their owners. Must they be shared before automation can tag them?**

No. An Enterprise Admin API key reads and sets project tags on private claude.ai projects as well. Project tags are labels, such as `team` set to `legal`, that group Claude Enterprise usage and cost in reports, and the Admin API for them is in beta for eligible organizations. This means the key reaches further than a person does, which is worth planning for before you build. Reading uses the `read:project_tags` scope for `GET` requests, and setting uses `write:project_tags` for `POST` requests.